**I strip thinking to slim down requests. Does it matter if I do that while Claude is waiting on a tool result, or keep just one of several adjacent blocks?**

Both matter on Claude models with preserved thinking, Claude Sonnet 5.5 and Claude Fable 5.2 included. As long as a tool call is open, send that turn's thinking back in your Claude API request, so that Claude completes the round with its reasoning.

Adjacent blocks act as a unit. When thinking blocks in one turn have no other block between them, they're checked together, which means you leave out the whole run or none of it. Across the wider history, omit only the oldest blocks, the newest, or all of them, and never ones in between.